**Handling rate limits in a large sweep**

Rate limits can appear when the research desk analyzes many tickers in one sweep. The recommended response has two parts: reduce concurrency below its default of 4, and cut down the number of tickers run during the live session, saving the entire watchlist for participants to try at home. In Anthropic's Research Desk workshop, built on Claude Managed Agents, the concurrency value is controlled by `DESK_CONCURRENCY`.